The `retry-after` response header tells the Anthropic Ruby SDK how long to pause before it repeats a failed Claude API request. The SDK waits for the duration that the header gives and then makes its next attempt. If there is no such header on the response, the SDK falls back to a short exponential backoff between attempts.